**Can I change the default usage credit limit for a whole group or seat tier through the API?**

You can't set those with the Claude Enterprise Admin API's `POST /v1/organizations/spend_limits`. That endpoint takes only `scope.type: "user"`, meaning a limit for one member. Send any other scope type and it answers 400 with the message "scope.type: not yet supported". Defaults at the seat-tier, group, and organization levels are configured in claude.ai settings, so make those changes there and keep the POST endpoint for individual overrides. The Admin API is in public beta for Enterprise organizations that have usage credits enabled, and this endpoint needs a key with the `write:spend_limits` scope.